Tomás leads a mobile team whose app depends on a shared repository. Twice now, a change there has surprised his developers, because nobody has time to read its activity.

Continuous monitoring, one type of routine in Claude Tag, covers this gap. A routine is recurring work that Claude runs on a schedule without waiting for a mention. In a monitoring routine, Claude watches a channel or repository for specific changes. When it finds something, it posts an alert or summary in the channel where the routine was set up.

A routine runs with the tools connected to its channel, so Tomás sets it up in one message in a channel with access to the repository. He names the repository, the changes that matter, the schedule, and what to post. Claude then keeps watch in a place that no one on the team has time to check.